**What's the exact opt-in string for displaying Claude's notes between tool calls? I can never remember the date on it.**

The string is `thinking-display-updates-2026-08-18`. It's a beta header, and every request that shows progress updates (Claude's short notes between tool calls) must send it. The Python SDK takes it in `betas`:

```python
response = client.beta.messages.create(
    model="claude-opus-5-5",
    max_tokens=16000,
    thinking={"type": "adaptive", "display": "updates"},
    betas=["thinking-display-updates-2026-08-18"],
    tools=tools,        # your tool definitions
    messages=messages,  # your conversation
)
```

Amazon Bedrock (bedrock-runtime) is the exception to note. There the same value goes in the request body, inside the `anthropic_beta` array:

```json
"anthropic_beta": ["thinking-display-updates-2026-08-18"]
```

The setting is available on select models, including Claude Opus 5.5 and Claude Sonnet 5.5.